**Q: What was Andrew Qu's first skill at Vercel, and why wasn't it just a blog post?**

It was a React best practices skill. One night a Vercel web engineer wrote down everything he knew about performance and making things feel fast, producing what Qu called a "web bible." The team then had to pick a format for distributing it. According to Qu, Vercel's Chief of Software, publishing it as docs on the Vercel blog felt too slow, and an MCP server felt too heavy for what was basically documentation. Anthropic's Skills had come out only a couple of months earlier, so Qu helped rebundle the contents as a skill with nested directories. The announcement drew millions of impressions, which he took as a sign that the community wanted skills to uplevel its agents.